**Multi-line messages and stopping the agent in `ant beta:sessions connect`**

*Every time I hit Enter my half-written message goes off to the agent. How do I add a line break? Also, how do I stop the agent mid-run?*

In the terminal view of `ant beta:sessions connect`, the ant CLI command (1.32.0 or later) for attaching to a Claude Managed Agents session, three actions cover this:

- **Enter** submits what you typed as a `user.message` event, which explains what you're seeing.
- **Alt+Enter** or **Ctrl+J** begins a new line without sending anything.
- **Esc** interrupts the agent while it is running, through a `user.interrupt` event.

Write the longer message using Alt+Enter or Ctrl+J between lines, and press Enter only when it is complete.